**We're on Enterprise and I picked "Only roles with Claude Tag access." Why can everyone in our org still use Claude Tag?**

That is expected when your organization has no custom roles. Claude Tag is Claude working in your Slack channels, and on the Enterprise plan every built-in role already grants the Claude Tag in Slack capability. With only built-in roles in play, setting `Who can tag Claude` to `Only roles with Claude Tag access` just limits Claude Tag to your organization's members: Slack users who have connected a Claude account in your organization. If you want a smaller group than that, create a custom role that grants or withholds the Claude Tag in Slack capability.